Rafael moves a research task from his laptop to a Claude Code cloud session. On the laptop, Claude read a statistics site without trouble. In the cloud session, Claude says the network blocks the domain, although this rule is in place:

```json
{
  "permissions": {
    "allow": ["WebFetch(domain:example.com)"]
  }
}
```

The rule approves the domain for WebFetch, the tool Claude Code uses to look something up on a web page. In a cloud session, an allow rule isn't enough when the network blocks the domain, because the cloud environment has its own network access settings.

Rafael keeps the allow rule and also adds the domain to the cloud environment's network access. A broader permission rule such as `WebFetch(domain:*)` wouldn't replace that step, since the block comes from the environment's network.